# Worked Example: Reviewing a Refactor of Claude Code Action

Suppose a pull request to `anthropics/claude-code-action` tidies up the action in five ways. A reviewer can check each change against the repository's CLAUDE.md.

**Change 1 moves token revocation into `run.ts`, the entrypoint.** This should be rejected. The GitHub App token is obtained early and revoked in its own `always()` step in `action.yml`, and revocation inside `run.ts` would be missed if the process crashed. SSH signing cleanup is a separate `always()` step on the same grounds.

**Change 2 renames the `run` step ID in `action.yml`.** Outputs such as `execution_file`, `branch_name` and `github_token` point at `steps.run.outputs.*`, so the outputs section has to be updated along with the rename.

**Change 3 deletes `prepareCompleted`.** The catch block in `run.ts` depends on it to tell a prepare failure from an execution failure, and the tracking comment displays a different message for each.

**Change 4 breaks the public API of `base-action/`.** CLAUDE.md says not to do this, as the directory is also published standalone under the name `@anthropic-ai/claude-code-base-action`. The reviewer should also remember that it gets its config from `INPUT_`-prefixed environment variables set by `action.yml`, not directly from action inputs.

**Change 5 adds a helper that reads `context.pullRequest` straight away and leaves a variable unused.** `GitHubContext` is a discriminated union, so `isEntityContext(context)` has to be called before entity-specific fields such as `context.pullRequest` or `context.issue` are accessed. The unused variable fails typecheck, because strict TypeScript runs with `noUnusedLocals` and `noUnusedParameters` enabled.